**I'm writing a tool entry for the Claude Messages API and assumed the arguments go under a key called `parameters`. Is that right?**

The key is `input_schema`. An entry in the request's `tools` array has three parts: a `name`, a `description` of what the tool does, and an `input_schema` describing its arguments. That schema has `"type": "object"`, a `properties` map with one entry per argument, and a `required` list naming the mandatory ones. Here is a weather tool with a single required string argument:

```json
{
  "name": "get_weather",
  "description": "Get current weather for a location",
  "input_schema": {
    "type": "object",
    "properties": {
      "location": {"type": "string", "description": "City name"}
    },
    "required": ["location"]
  }
}
```

Descriptions appear at two levels in this example: one for the tool as a whole and one for the `location` property.